**We route documents around with labels on them. Does the PDF Viewer plugin from Anthropic only offer a fixed set of stamps, and how do I get the stamped file out afterwards?**

The stamps are not limited to a fixed set. Anthropic's PDF Viewer plugin, in the anthropics/knowledge-work-plugins repository, can stamp approvals on a PDF with APPROVED, DRAFT or CONFIDENTIAL, or with any custom label you want, so your team's own wording works too. To get the file out, use the toolbar in the plugin's interactive viewer: the annotated PDF is exported from there as a download.